**The Gmail connector in the Claude apps: what it does and who can use it**

A connector links Claude to an outside service so that Claude can work with the data there. The Gmail connector does this for a Google email account. With it, Claude can search your mail and answer questions from what it finds. It can also act on the mailbox: Claude can draft a message, send it, reply, forward, apply labels, move email to Trash, or mark it as spam.

The ability to act comes with a warning. In some settings, the **Auto** permission mode among them, Claude can send and change email without asking you first. If you want to sign off on every change, review the approval settings before you start.

All Claude plans include the connector: Free, Pro, Max, Ultra, Team, and Enterprise. Team and Enterprise add one prerequisite. Members of those organizations don't see Gmail in their connector list until an Owner or Primary Owner has enabled it for the organization.

The connector is built for Gmail. An organization whose email runs on Outlook should use Claude's Microsoft 365 connector instead.

Claude's reach into your mail is bounded in several ways. You authenticate directly with your Google account, and Claude accesses data only from the account that you connected. When it answers a question, it retrieves the minimum information that the answer needs. Your existing Gmail permissions stay in force as well, so the only email Claude can search is email that you can access yourself.